**We're new to all of this. Is there any training that goes with Claude for Small Business, and does it cost anything?**

There is a course called AI Fluency for Small Business, and it is free. It is offered on demand, so you take it when you choose. Anthropic's changelog mentioned the course in the same entry that announced Claude for Small Business, describing it as available alongside the product. Claude for Small Business itself is the package of connectors and ready-to-run workflows that you toggle on in Claude Cowork to work with tools such as Intuit QuickBooks, Canva, and Docusign.